**I'm generating fake inputs for my prompt with the Claude Cookbook notebook, and they're decent, but the customer questions sound too casual for my product. I assumed I'd just have to rerun it until I got lucky. Is that the only way?**

No, you can steer it. In the Python notebook "Generate synthetic test data for your prompt template" (model `claude-sonnet-5-5`), Claude writes a plan inside `<planning>` tags, and the notebook saves that plan as `planning_text`. Edit the text, for example to ask for a more formal customer query or longer, more detailed documents, and pass it back:

```python
result = get_test_data(prompt_template, USER_EXAMPLES, planning_text)
```

The notebook's `get_test_data` helper appends your plan to the prompt and tells Claude to follow that plan instead of writing a new one.